**One home for the shapes of decision and audit documents**

Two parts of Anthropic's MongoDB fraud-review cookbook for Claude Managed Agents rely on the same helpers for shaping decision and audit documents: the AP2 (Agent Payments Protocol) module and the `record_decision` handler in the notebook. The shapers are shared between them and kept in one place within the `mongodb_on_cma` package of the claude-cookbooks repository. That place is `tools.py`, the same module that seeds the Atlas collection and builds its indexes.